New Claude Team plans carry a two-seat minimum under a change Anthropic announced on July 16, 2026, replacing the earlier minimum of five seats. Anthropic's stated reason was to let a small team get a business plan. With the lower minimum, such a team can sign up for the Team plan without paying for five seats.